**Symlinks under local-path and `command` source installs**

Two kinds of Claude Code plugin install follow a narrower symlink rule: plugins installed from a local path, and plugins from a `command` source whose `mode` is `copy`, the default value. For these, Claude Code preserves a symlink only if it resolves within the plugin's own directory. Every other link is skipped. That includes a link to a sibling plugin in the same marketplace, which under the general marketplace rule would be dereferenced and have its content copied into the cache.